`ant beta:organization:rate-limits list` prints the rate limits of a whole Anthropic organization, and `ant beta:organization:workspaces:rate-limits list` does the same for one workspace. These `ant` CLI commands correspond to two Claude Admin API endpoints: `GET /v1/organizations/rate_limits` at the organization level and `GET /v1/organizations/workspaces/{id}/rate_limits` at the workspace level, where `{id}` is the workspace's ID. Both lists support pagination, so a single response may not hold every entry.

```bash
ant beta:organization:rate-limits list
```